`review-cases/<id>.json` is the Amazon S3 path where Anthropic writes a Safety Case, its request to investigate messages, in Enterprise Frontier Safeguards (beta):

```json
{
  "schema_version": 1,
  "id": "rvc_01Hq3Zt8KpWv5NcR2yLbXs7D",
  "status": { "type": "open" },
  "created_at": "2026-11-23T18:42:07Z",
  "updated_at": "2026-11-23T18:42:07Z",
  "workspace_id": "wrkspc_01AbCdEfGhJkLmNpQrStUvWx",
  "policy_categories": ["cyber"],
  "enforcement_action": null,
  "transcripts": [
    {
      "item_id": "msg_01XFDUDYJgAACzvnptvVoYEL",
      "object_key": "transcripts/flagged/4da8b33b-8235-3151-ffb5-1e5cc2230505/MESSAGE_SOURCE_PUBLIC_API_SAMPLING_CALL-msg_01XFDUDYJgAACzvnptvVoYEL.json"
    }
  ],
  "derived_data_object_keys": []
}
```

Later schema versions can add fields. The `rvc_` ID names this file and your response file, and the Safety Cases API uses it too. Both timestamps are UTC. `workspace_id` starts with `wrkspc_`, or is `null` when the messages name no workspace. `derived_data_object_keys` lists extra files that Anthropic adds, and is empty if there are none.